**Q: My tool call in the MCP Inspector just sits there with a dialog tagged `input_required`. Is it hung?**

No, it is waiting for you. On a modern (2026-07-28) connection a tool can use multi-round tool results (MRTR): it returns `input_required` with an embedded request instead of a final result. The Inspector drives these rounds manually, so each one pauses at the pending-request modal, the dialog the web client opens whenever a request needs your answer. Once you answer, the Inspector retries the original request.

Afterwards, look at the Protocol view. All the `tools/call` rounds are grouped as one MRTR conversation, for example Round 1 tagged `input_required` and Round 2 `complete`, and unrelated traffic stays outside that group. One exception to the pause: an embedded `roots/list` is answered silently from configured roots.